Every month the owner of a chain of bike shops exports sales to a spreadsheet file and wishes something would read it and explain the numbers with charts. For her developer, the closest official starting point is the data_analyst_agent cookbook for Claude Managed Agents. It takes a CSV as input and produces a narrative HTML report with charts, using pandas and plotly.

The cookbook demonstrates four primitives, the building blocks of Claude Managed Agents: environment `packages`, file mounting, streaming and artifact retrieval. Together they cover the path from the input file to the finished report. The example bank of the launch-your-agent skill, collected 2026-06-14, lists it among the applied cookbooks and names it a good reference for any "analyze my data and report" agent.